Custom Connectors serve as the bridge between Claude and remote MCP servers, which are Model Context Protocol servers hosted on the internet. They support two paths. A user can connect Claude to an existing remote MCP server provided by a third-party developer. A user can also build their own remote MCP server to connect Claude with any tool. Either way, Claude gets a direct link to the tools and data sources used in the person's workflows.